The OAuth client entered in the Claude developer portal isn't used by every connection to a directory listing with an Anthropic-held client secret. Some connections, such as older ones, take a different path. They use the client from the user's organization or from Anthropic if either exists. Otherwise they rely on the server's own registration through Dynamic Client Registration (DCR) or a Client ID Metadata Document (CIMD). Sign-in fails for those connections when no such client exists and the server supports neither DCR nor CIMD.